Requests to Claude Managed Agents (the managed harness in which Claude runs as an autonomous agent) already carried the beta header `managed-agents-2026-04-01` from the April 8, 2026 launch onward. On May 6, 2026, that same standard header came to cover two more features, each at the beta stage. One of them was Outcomes, and the other was multiagent orchestration.